Totals, rates, trends and the question "how do we calculate this?" all call for a number drawn from a warehouse, a database, or a CSV or SQLite file. In the Claude marketplace plugin Analytics Agent, one skill is meant for such questions. It retrieves the number and displays a card showing the calculation behind it. That skill is named "ask".